**Q: No image uploaded. How does slack-gif-creator draw shapes?**

It draws them with PIL's `ImageDraw` primitives, the basic shape-drawing calls in that imaging library. The slack-gif-creator skill in Anthropic's anthropics/skills repository names four for drawing from scratch: `draw.ellipse` for circles and ovals, `draw.polygon` for stars, triangles and any other polygon, `draw.line` for lines, and `draw.rectangle` for rectangles. Its examples pass `fill`, `outline` and `width` to the closed shapes, and `fill` and `width` to lines. Here `frame` is the PIL image being drawn on.

```python
from PIL import ImageDraw

draw = ImageDraw.Draw(frame)

draw.ellipse([x1, y1, x2, y2], fill=(r, g, b), outline=(r, g, b), width=3)

points = [(x1, y1), (x2, y2), (x3, y3), ...]
draw.polygon(points, fill=(r, g, b), outline=(r, g, b), width=3)

draw.line([(x1, y1), (x2, y2)], fill=(r, g, b), width=5)

draw.rectangle([x1, y1, x2, y2], fill=(r, g, b), outline=(r, g, b), width=3)
```